# Postmortem: a PHP streaming endpoint that failed on only one server

**What happened.** A team shipped an endpoint that streams short product blurbs from the Claude API with the Anthropic PHP SDK. It worked on every laptop. On the staging server, each request failed before any text appeared, with the error `Unknown named parameter $model`.

**The code involved.** The handler calls `createStream`, the streaming method on `$client->messages`, and prints text as it arrives:

```php
use Anthropic\Messages\RawContentBlockDeltaEvent;
use Anthropic\Messages\TextDelta;

$stream = $client->messages->createStream(
    model: 'claude-opus-5-6',
    maxTokens: 64000,
    messages: [
        ['role' => 'user', 'content' => 'Write a blurb for a steel water bottle'],
    ],
);

foreach ($stream as $event) {
    if ($event instanceof RawContentBlockDeltaEvent && $event->delta instanceof TextDelta) {
        echo $event->delta->text;
    }
}
```

**What was ruled out.** The parameter names were right: the call uses `model`, `messages` and the camelCase `maxTokens`. The loop was also right. A delta is an incremental piece of the response, and a piece of text arrives as a `RawContentBlockDeltaEvent` whose `delta` is a `TextDelta`. The handler tests both classes with `instanceof` before it reads `$event->delta->text`.

**Cause.** Staging still had an old SDK release installed. In v0.4.0 and earlier, methods took a single `$params` array, so a call that passes `model:` by name throws this error. Streaming with named parameters requires v0.5.0 or later, which the laptops already had.

**Fix.** The team upgraded the Composer package, `anthropic-ai/sdk`, on the server:

```bash
composer require "anthropic-ai/sdk"
```

With v0.5.0 or later in place, the handler ran without any change to its code.